A competitor cannot buy the behavioral fingerprint of thousands of users who have refined their workflows inside a product, argues Anthropic's Founder's Playbook, because that data is tied to a specific time and context. The data comes from signals like accepted and rejected outputs, which guide the roadmap. Better features then bring more use, more use brings more feedback, and the feedback brings further improvement. The playbook's name for this cycle is compounding value.